After an afternoon of approving permissions and saving settings, Arjun, the IT generalist at a small charity, wants proof that Claude can now act in Outlook. His first idea is to have it message the whole staff list, which would bother thirty people just for a test.

A gentler check exists for the write tools of Claude's Microsoft 365 connector, the tools that let Claude send email, manage drafts and calendar events, create and update files, and send Teams messages. Once they are enabled, ask Claude for a low-risk write action, such as:

"Draft an email to myself, but don't send it."

If Claude carries it out, write tools are active and nobody else has received anything. A search would not answer Arjun's question, since read and search tools work the same whether or not write tools are enabled.